**Can two coworkers sponsor me for MCP membership?**

*Two people on my team are already MCP Members and offered to back me. Is that enough?*

Not if both of them come from the same organization. The Model Context Protocol (MCP) Contributor Ladder, defined in SEP-2148 (created 2026-01-15), allows two sponsorship routes to the Member role, the rung for established contributors. The first takes two sponsors, each an existing Member or Maintainer, who belong to different organizations. The second takes a single sponsor, provided that person is a Core Maintainer or a Lead Maintainer. In your case, keep one teammate and find a second Member or Maintainer from another organization, or seek the backing of one Core or Lead Maintainer.